Two files or four keys: the amount you erase to drop a setup-created certificate authority (CA) from a Claude Enterprise MCP tunnel depends on the deployment. From a Docker Compose deployment directory, the files go with:

```bash
sudo rm data/ca.crt data/ca.key
```

A Helm install has the keys nulled by a patch:

```bash
kubectl -n mcp-tunnel patch secret mcp-tunnel \
  -p '{"data":{"ca.crt":null,"ca.key":null,"ca-pending.crt":null,"ca-pending.key":null}}'
```

Neither command can be reversed, and server certificate renewal is blocked until setup succeeds. Both belong to the **Delete the stored CA** step.